How much does one broken cache really matter? The builder of a genealogy tool, which keeps long family records in Claude's context, wants a ratio before refactoring her request code.

On the Claude API, a change that invalidates the prompt cache turns cheap reads of the affected prefix into a fresh write. Writing to the 5-minute cache costs 1.25x the input price. The read price depends on the model, so the penalty does too. At list prices:

| Model | Cache read | Write versus read |
| --- | --- | --- |
| Claude Haiku 5.5 | 0.1x input | 12.5 times |
| Claude Opus 5.5, Claude Sonnet 5.5 | 0.05x input | 25 times |
| Claude Fable 5.1, Claude Fable 5.2, Claude Mythos 5.1, Claude Mythos 5.2 | 0.025x input | 50 times |

If her tool runs on Claude Fable 5.2, rewriting a stretch of records costs as much as reading that stretch 50 times.